**Briefing: How `build-agent` Aims for a Skill That Gets Used**

*Subject.* `build-agent` is a skill in Anthropic's Small Business plugin, stored in the anthropics/knowledge-work-plugins repository on GitHub. It watches an owner perform a hand-done task or listens to a description, works out what varies and what stays fixed, writes a skill with approval checkpoints, registers it with the plugin's router and shares it with the team. The owner can then call the skill by name or schedule it.

*Input.* The preferred starting point is a task the owner has just walked through in the conversation. That transcript is the specification, so Claude is told to extract from it instead of interviewing the owner again. The owner's corrections count as its most valuable part, as they hold judgment that would otherwise have gone unstated.

*Output.* What gets written matches the plugin's other skills: a `SKILL.md` with frontmatter and numbered steps, with a `reference/` folder added if the detail warrants it.

*Interruptions.* Approval gates are required on every step that sends, spends, publishes or deletes, and on every step where the owner hesitated. They are also limited, because `build-agent` judges a skill that asks permission nine times to be worse than manual work. Further guidance on gates is in `reference/skill_authoring.md`.

*Proof.* Before the owner relies on the new skill, Claude is to run it on a case with a known answer, ideally the walk-through case, and show the output beside the by-hand result. Any mismatch is fixed and rerun, never offered as close enough. The skill reasons that seeing a known-good result reproduced leads an owner to schedule it, while an owner without that evidence checks every manual run and saves nothing.